An agent built on the Claude API starts with a dozen tools and gains more every month. It already matches two signals for loading tools on demand: a count of 10 or more and a library that keeps growing. Three other signals point the same way: definitions that exceed 10k tokens, declining accuracy in tool selection as the list lengthens, and 200+ tools pooled from several MCP servers. Any of these calls for the tool search tool, which has Claude search the catalog and load only what a request needs.